**The quoted heredoc delimiter `<<'YAML'` with `ant`**

`<<'YAML'` opens a heredoc, an inline block of stdin text, and the quotes around the delimiter disable shell expansion inside it. Use this form when passing a body to Anthropic's `ant` CLI for the Claude API. A line containing `YAML` closes the block. This example creates a Managed Agent (beta):

```sh
ant beta:agents create <<'YAML'
name: Research Agent
model: claude-opus-5-6
system: |
  You are a research assistant. Cite sources for every claim.
tools:
  - type: agent_toolset_20260401
    default_config: {permission_policy: {type: auto}}
    configs:   # a research agent needs the web; otherwise set both to false
      - {name: web_fetch, enabled: true}
      - {name: web_search, enabled: true}
YAML
```